A dating app sends incoming support messages to Claude for sorting, and its router treats a missing label as an empty string. The developer wants to tell apart a ticket that Claude would not handle from one that merely parsed badly. The Claude API marks a declined request in the response: `stop_reason` equals `"refusal"`.

Check that field before touching the text. In a deployed Python classifier calling Claude Haiku 5.5:

```python
message = client.messages.create(
    model="claude-haiku-5-5",
    max_tokens=2048,
    output_config={"effort": "low"},
    messages=[{"role": "user", "content": classification_prompt}],
    stream=False,
)
if message.stop_reason == "refusal":
    raise RuntimeError("Claude declined to classify this ticket.")
```

A declined response lacks complete text, so searching it for the `<summary>` and `<intent>` tags that the prompt requested makes no sense. Raising the error stops the function at that point, ahead of the regular expressions that extract the two values.